**An agent goes quiet after access is removed**

An administrator revokes a departing contractor's access, and the contractor's on-call agent stops getting incident webhooks from an MCP server. Daniel, who inherits the agent, finds an unfamiliar message in the forwarded stream and wonders whether delivery is only paused.

It is a `terminated` control envelope from the MCP Events extension (SEP-3415, 2026-10-05):

```json
{"type":"terminated","error":{"code":...,"message":...,"data":...}}
```

The envelope means that the subscription has ended, for example because authorization was revoked, and that it no longer exists on the server. This differs from suspension, in which a server may pause delivery after repeated failures and a later successful refresh reactivates it. Daniel's client should stop waiting for events on that subscription and inspect `error`. The webhook endpoint MUST forward `terminated` envelopes to the client by the same channel it uses for events.